When a repository has no review level of its own, Claude's code reviews use the organization's default level, which is `low`, `medium` or `high`. Repositories that set their own level fall outside this default. The Compliance API's effective organization settings response (`GET /v1/compliance/organizations/{organization_id}/settings`) shows the default currently in force in the string setting called `claude_code_review_level`.